An advisor with a full afternoon wonders whether Claude can work out the changes a household's portfolio needs and send the orders while she is in meetings. The portfolio-rebalance-review skill in Anthropic's Claude for Financial Advisors plugin covers the first half only. It prepares a draft rebalance plan for advisor review and tells Claude never to place an order.

This follows the plugin's division of work: Claude gathers, organizes, compares and presents information, while the advisor exercises judgment, makes the recommendation and gives the advice. All buy/sell output from the skill is one draft plan for the advisor to weigh, and it is not advice.

If she wants a second option, she has to request it. An alternative approach, such as using contributions only or rebalancing to the band edge rather than to target, is drafted only on request and placed beside the first plan.